Does taking a person out of a Claude Enterprise group also take them out of the organization? No, they stay an organization member and only the group membership ends. A response with `type: "rbac_group_member_deleted"` tells you it worked. A 404 means the user was not in the group, and a 400 is what `scim` groups return, since the identity provider manages their membership. The Admin API call that does this needs the `write:rbac_groups` scope and is `DELETE /v1/organizations/rbac_groups/{rbac_group_id}/members/{user_id}`.